Whichever route a project takes to Claude, whether Claude Models on Google Cloud (Google managed or Anthropic managed), Microsoft Foundry, Amazon Bedrock, Amazon Bedrock (bedrock-runtime), Claude Platform on AWS or the Claude API itself, one way of citing its own documents is rated stable there. The same capability qualifies for zero data retention (ZDR), with the caveat that Covered Models are subject to restrictions. That capability is search results, used by sending `search_result` content blocks.